# Runbook: Letting Claude Write to a Ticketing API Through Claude Tag

**Goal.** Claude should read tickets and create new ones on `tickets.example.com`, without this rule granting edits or deletions. The steps use the Claude Tag API, a beta for Claude Enterprise organizations. A domain entry is a Bundle's rule that allows or blocks matching requests.

**1. Don't rely on the defaults.** An allow entry added with nothing but `hosts` covers every path on port `443`, and only `GET`, `HEAD` and `OPTIONS`. Ticket creation by `POST` falls outside it, as do `PUT`, `PATCH` and `DELETE`.

**2. Pick between a list and `null`.** Sending `methods` as `null` admits every method, which is more than the goal needs. An explicit list fits better. The field accepts `GET`, `HEAD`, `POST`, `PUT`, `PATCH`, `DELETE` and `OPTIONS`.

**3. Add the entry.** Send this request with an Enterprise Admin API key and the Claude Tag API headers. Both `match` and `action` are required.

```http
POST https://api.anthropic.com/v1/organizations/claude_tag/bundles/{bundle_id}/domains

{
  "match": {
    "hosts": ["tickets.example.com"],
    "methods": ["GET", "HEAD", "OPTIONS", "POST"]
  },
  "action": {"type": "allow"}
}
```

The body repeats the read methods so that the entry lists everything it should match. The API answers with the created entry.

**4. Look for other routes to the host.** An allow entry that names a host and lists methods is the way to let only those methods through, but it has a limit. A `DELETE` to `tickets.example.com` still succeeds in passing when a credential or a second allow entry matches it. Review the Bundle's existing entries with `GET /domains` under the same Bundle URL, which returns a paginated list, and review its credentials as well.